The onboarding subcommand of the `claude-api` skill, `/claude-api managed-agents-onboard`, scaffolds a new agent for Claude Managed Agents (beta) from inside Claude Code. It works as an interview. Along the way it explains how Agent configs differ from Sessions, templates an agent config, configures environments and tools, and sets up the session loop. It also covers the mandatory Agent (once) → Session (every run) flow, in which each agent is created once and referenced by ID. Runnable code for your language is emitted as part of the result.